# Decision guide: which Connector Request Block endpoint to call

Anthropic's beta organization API offers four endpoints for Connector Request Blocks, the records that block individual directory connectors for an organization. The right one depends on the goal.

**Seeing all of the organization's blocks.** List Connector Request Blocks needs no connector ID. Its results put the most recently set block at the top.

```
GET /v1/organizations/connector_request_blocks
```

**Checking one connector.** When the connector's `directory_connector_id` is known, Get Connector Request Block fetches the organization's block for that connector alone.

```
GET /v1/organizations/connector_request_blocks/{directory_connector_id}
```

**Blocking a connector.** Set Connector Request Block applies to one directory connector for the whole organization. It works regardless of whether a member has asked for the connector, so it suits both a connector that members requested and one that nobody has mentioned.

```
POST /v1/organizations/connector_request_blocks/{directory_connector_id}
```

**Reopening a connector to requests.** Delete Connector Request Block takes away the organization's block for one directory connector, with the result that members can ask for it again.

```
DELETE /v1/organizations/connector_request_blocks/{directory_connector_id}
```

Three of the four operations share one path, ending in `{directory_connector_id}`, and differ only in HTTP method: GET reads the block, POST sets it and DELETE removes it. Listing is the only operation that uses the bare collection path without an ID.